The **Breakdown** tab, in beta, was added to an organization's Analytics page in Claude for Government release 2026.12.16.1. It showed usage and estimated spend split by member, by product, or by model. Each view covered up to 31 days at a time.